**Q: What should `networkPolicy.egress.anthropic` contain when our Claude Enterprise MCP tunnel reaches Anthropic through a forward proxy? Anthropic's addresses?**

Give it the forward proxy's IP ranges and port. Connections to Anthropic travel through the forward proxy, so with the Helm chart's egress policy turned on, the `anthropic` key describes that proxy. For a proxy at `10.20.0.15` listening on port 3128:

```yaml
networkPolicy:
  egress:
    enabled: true
    anthropic: {port: 3128, cidrs: [10.20.0.15/32]}
```

With the policy on, also list your own MCP servers under `networkPolicy.egress.mcpServers`. This block is only for installs that use the chart's egress policy. If yours doesn't, omit `networkPolicy` from the forward proxy values and merge only the `HTTPS_PROXY` settings.